`analyze_citeseq` is the complete pipeline function defined in the totalVI reference of the scvi-tools skill, in Anthropic's Bio-Research plugin (anthropics/knowledge-work-plugins). It accepts two AnnData objects from a CITE-seq experiment, one for RNA and one for surface proteins, and both must hold raw counts. Optional arguments name the batch column in `obs`, the number of highly variable genes and the latent dimensions. It returns a tuple of the processed AnnData and the trained totalVI model.

```python
def analyze_citeseq(
    adata_rna,
    adata_protein,
    batch_key=None,
    n_top_genes=4000,
    n_latent=20
):
```